To protect its prompt cache, a plant-disease identification service keeps `tool_choice` fixed on every Claude API request and steers tool use by rewriting its system prompt. That trade is backward.

The cache has three tiers: tools, system and messages. Rewriting the system prompt invalidates both system and messages. Changing `tool_choice`, the parameter that governs how the model selects tools, invalidates only the messages cache. The developer can leave the system prompt alone and vary `tool_choice` per request without losing the cached tools and system prefix.

Images and message content sit in the same group. A change to the leaf photos or to message text invalidates the messages cache and never touches tools or system. The change is not free, since the messages tier is still lost. The `tools` list itself must stay stable: adding, removing or reordering definitions invalidates all three tiers.